Download Plugin Version Archive, in the Plugins API for Claude Enterprise organizations, has three error codes of its own, reported in the response body under `error.details.error_code`:

- `cmek_key_disabled`, with HTTP status 400
- `cmek_key_network_blocked`, with HTTP status 400
- `sandbox_egress_restricted`, with HTTP status 403

Like any method of the API, it can also return the general HTTP errors.